**`prependPlugins` inside a Cowork cloud container**

`prependPlugins`, the Claude Code setting that lists the plugins placed above a person's own, has limited power in a Cowork cloud session that asks its organization for its managed settings. The only such list that session can hold comes from a file in its container, and the session can write that file as well as its environment can. The list may therefore add a hold and never lift one, which means it cannot unseat the built-in security mod `sec-default`.